**Q: How do I get out of the chat in the Kotlin MCP tutorial client, and will one failed query crash it?**

Type `quit`, or end the input stream. In the Model Context Protocol (MCP) Kotlin client tutorial, `chatLoop()` reads each line with `readlnOrNull()` and breaks when it returns null. It also trims and lowercases the input before comparing, so `QUIT` or `quit` with stray spaces exits too. A failed query doesn't end the session: `processQuery(message)`, the function that sends the query to Claude and runs tools, sits inside `try-catch`, so an exception prints an error and the prompt returns.

```kotlin
suspend fun chatLoop() {
    while (true) {
        print("\nQuery: ")
        val message = readlnOrNull() ?: break
        if (message.trim().lowercase() == "quit") break

        try {
            val response = processQuery(message)
            println("\n$response")
        } catch (e: Exception) {
            println("\nError: ${e.message}")
        }
    }
}
```